**I expected my oldest Claude Managed Agents sessions at the top of the list, but the latest ones come first. How do I flip that?**

Newest first is the default for `GET /v1/sessions` in Claude Managed Agents (beta). The endpoint sorts by creation time, and the `order` query parameter picks the direction. It takes `asc` or `desc`, and leaving it out gives you `desc`. To see the oldest sessions first, request `GET /v1/sessions?order=asc`. Pick the direction before you begin paging and keep it on later requests: each `page` cursor encodes the `order` of the request that produced it, and reusing a cursor with a different `order` returns a 400 error.